**Automatically migrated items in the Claude Desktop move to Claude Enterprise**

Once turned on, the Claude Desktop migration from a cloud provider to Claude Enterprise brings several things over with no extra step: chats, which appear as tasks; app preferences; local MCP servers; most desktop extensions; and tasks and projects together with their folders. There are two folder exceptions. Session and project folders that the `allowedWorkspaceFolders` setting leaves out don't migrate. A few system or network folders don't migrate either, though the user can attach most of those again.